**Why is there suddenly a row called `my-session (2)` in my Claude Code agent list? I never typed a name like that.**

Claude Code added the number itself. Agent view, the research-preview screen opened with `claude agents`, shows one row per background session. Starting with v2.1.246, when you move a named conversation to the background again, Claude Code can give the new row a numbered name such as `my-session (2)`. The row that already existed keeps its name, `my-session`, so the numbered one is the newer of the two.

Before v2.1.246, backgrounding a named conversation again added another row under the identical name, which left two rows whose names did not distinguish them.